A developer has settled on Claude Mythos 5.2 for a literature-review assistant and now has to choose where to host it. Reviews run long, so she needs early material summarized without losing the reasoning attached to recent turns.

Her requirement matches compaction with preserved thinking, a Messages API beta. The API writes the summary, and thinking blocks in turns kept after it can stay valid. For Claude Mythos 5.2 and Claude Mythos 5.1, it is supported in three places only: the Claude API, Claude Models on Google Cloud (Google managed), and Microsoft Foundry (hosted on Anthropic). Amazon Bedrock, Claude Platform on AWS, and Microsoft Foundry (hosted on Azure) list neither Mythos model for this feature.

She should host on one of the three supported platforms and send the `compact-2026-09-04` beta header. Any of the other three would mean choosing a different model.